The Code Modernization plugin in the Claude marketplace follows a structured workflow with six named stages, written in its listing as assess / map / extract-rules / reimagine / transform / harden. It applies this workflow to legacy codebases such as COBOL, legacy Java/C++ and monolith web apps, and it uses specialist review agents as well.